**Q: I'd like Claude Sonnet 5.6 to operate a desktop through computer use on Claude Models on Google Cloud (Anthropic managed). Is that supported, and which tool version goes in the request?**

Computer use is supported on Claude Models on Google Cloud (Anthropic managed). With Claude Sonnet 5.6, specify `computer_toolset_20260801`. The same applies to Claude Opus 5.6. Both models reject `computer_20251124`, so any sample code carrying that version needs the tool changed first. Claude Fable 5.2 and Claude Mythos 5.2 also reject `computer_20251124` on this platform.

Beyond those cases, the full set of tool versions that the platform accepts is unconfirmed, meaning it hasn't been verified either way. If you later pair a different model with a different version, test the combination before depending on it.